Sessions with Claude for Microsoft 365 in Outlook, Word, PowerPoint, and Excel are covered by the local session endpoints of the Claude Compliance API, and that coverage stopped being beta on September 24, 2026. To recognize these sessions, check the start of the `product_surface` value: for all four apps it begins with `office_agents`.